**Case study: a second Docker Compose install brings one new MCP server to an existing tunnel**

A team on Claude Enterprise ran an MCP tunnel with a Helm install. It deployed another install with Docker Compose, using the **Setup token** option and the same routes. The `docs` server already had a connector; `search` didn't.

**CA check.** After the new setup token was revoked, the engineer printed CA fingerprints for the Owner to compare with **Certificates** on the tunnel's page. The check covers all installs of a tunnel, including stopped ones and ones that share a cluster or host. She addressed the Helm install by its name and cluster context and the Compose install by its deployment directory. An added host would have used its first host's CA.

**OAuth case.** The authorization server was inside the network, so she classified it before requesting a connector. It had a route and split metadata, which allows the standard steps on one condition: `authorization_servers` in the `search` server's `/.well-known/oauth-protected-resource` must list the route's hostname. It didn't, so she edited the document, since sign-in can fail otherwise. Had there been no route, she would have set up OAuth sign-in instead. With a route but no split metadata, the path would have been to set the Tunnel OAuth configuration.

**Connector.** She skipped `docs` and sent the Owner the `search` URL, the authentication settings, and the OAuth client ID. In **Organization settings > Connectors**, the Owner clicked **Add connector** (the button can also read **Add**), picked the custom option and **Web**, entered the details, left **Tunnel OAuth configuration** off, and clicked **Add**.